**Honestly, our legal team has no checklist. We look at each launch and wing it. I assume the product-legal setup is supposed to write that down as it is and not make up a process for us?**

Your assumption is correct. The `cold-start-interview` skill of the product-legal plugin, in Anthropic's claude-for-legal repository, instructs Claude: "Don't invent a framework they don't use." A review framework here means the set of categories checked on every launch. If a team freestyles every review, the skill tells Claude to capture that fact, with the wording "reviews are ad hoc, no formal checklist." Structure isn't ruled out for good: the skill notes that the plugin's `launch-review` skill can offer it later.